To see which external plugins moved during a SHA refresh, and from which commit to which, a workflow needs a record holding the plugin's name together with the previous and the new pin. The `bump-plugin-shas` action from `anthropics/claude-plugins-community` supplies these records as a JSON array of `{name, old_sha, new_sha}` objects. That array is the output called `bumped`, one of three that the action provides alongside `skipped` and `pr-url`.